Whether you read a Claude Tag Bundle's repositories or change them, the Claude Tag API (beta, Claude Enterprise only) answers with the same JSON shape. In the response below, the Bundle gives Claude write access to `acme-labs/*` and `acme/api` through `repositories`, and read-only access to `acme/docs` through `read_only_repositories`. The `bundle_id` field identifies the Bundle, and `type` is `"bundle_repositories"`.

```json
{
  "type": "bundle_repositories",
  "bundle_id": "capp_011CZkZjLP1cWxj5EtMmdgbq",
  "repositories": ["acme-labs/*", "acme/api"],
  "read_only_repositories": ["acme/docs"]
}
```